**Our Zoom webhook endpoint has been flaky. Will Zoom turn it off the first time one of its periodic checks fails?**

No. According to the webhook server example in the rest-api skill of the partner-built Zoom plugin (in Anthropic's `anthropics/knowledge-work-plugins` repository), Zoom revalidates webhook endpoints automatically every 72 hours, and it escalates in steps when those revalidations fail consecutively. After 2 failures, Zoom sends a first email notification. A second email notification follows after 4 failures. At 6 consecutive failures, Zoom disables the webhook. A single failed revalidation therefore doesn't switch the webhook off, and two email warnings come before the endpoint is disabled.